A subpoena response template needs to identify the case reference and jurisdiction, confirm preservation and give the timeline for compliance. Two further elements are conditional: specific objections go in if there are any, and a reference to the privilege log goes in if applicable. This list belongs to the Subpoena / Legal Process category of `/legal-response`, the legal-response skill in Anthropic's Legal Productivity Plugin, which says counsel almost always needs to review these responses individually.